API Connections - Automations.app, a Claude marketplace plugin made by Automations.app, is described in its listing as a set of 12 independent API connection skills. The listing names the areas those skills address: secure authentication, validation, field discovery, read-only queries, pagination, sync, caching, quotas, normalization, permissions and credential lifecycle.